**Q: I figured the Claude Cookbook compiled-rules approach is the way to do any moderation with Claude. Should I use it for violence detection, and for a one-time labeling job?**

Neither case suits it. "Content policy enforcement with Claude" compiles your written policy into JSON rules evaluated by an engine that never calls a model, and it fits when that policy is yours and changes often. Single-category detection with an industry-standard taxonomy, such as CSAM or violence, is a poor fit; dedicated classifiers are the right choice there. One-off classification with no policy changes expected is also a poor fit, because a plain classification prompt is simpler.